An economics professor wants to start from one director's name and find everyone who files at the same companies. The Archil EDGAR demo in anthropics/claude-quickstarts supports this through the first data that its `seed.py` script loads: the SEC's insider transactions data sets. They hold every Form 3, 4 and 5 since 2006 as quarterly tab-separated tables, about 10 MB zipped and 100 MB unpacked per quarter, across 80-odd quarters.

Three tables in each quarter matter:

- `REPORTINGOWNER.tsv` says who filed: CIK, name, relationship and title.
- `SUBMISSION.tsv` says which company.
- `NONDERIV_TRANS.tsv` says what they traded.

They join on the `ACCESSION_NUMBER` column. That shared key is what lets an agent walk from a person to their companies, and from there to the other people at those companies.